**Q: Which extra fields go with which key mode when I fill in `jwks` for a Claude federation issuer? I keep mixing them up.**

Every `jwks.type` of a Workload Identity Federation issuer has one companion field of its own:

```
{ "type": "discovery", "discovery_base": "https://..." }
{ "type": "explicit_url", "url": "https://..." }
{ "type": "inline", "keys": [...] }
```

`discovery_base` is optional, and you set it when the discovery URL differs from `issuer_url`. The three fields are mutually exclusive, so use only the one that belongs to your chosen type.

One more optional field, the `ca_cert_pem` string, is shared by `discovery` and `explicit_url`. It exists for issuers that serve TLS from a private certificate authority. The `inline` mode makes no outbound request to the issuer.